**Having a person approve keystrokes and clicks**

Human review of keyboard input in the Claude SDK computer toolset (beta, Python and TypeScript) means pausing on three tools: `type`, `key` and `hold_key`. Reviewing clicks adds eight more, listed in the TypeScript code below. Your `confirm` function compares the called tool's name against the chosen names, approves at once when there's no match, and otherwise prompts through your own `askUser`. The chosen names are kept in a set called `ASK_FIRST`; use `new Set(KEYBOARD)` to gate the keyboard alone.

```typescript
import type { BetaComputerConfirmContext } from "@anthropic-ai/sdk/helpers/beta/toolsets";

const KEYBOARD = ["type", "key", "hold_key"];
const CLICKS = [
  "left_click", "right_click", "middle_click", "double_click",
  "triple_click", "left_click_drag", "left_mouse_down", "left_mouse_up"
];
const ASK_FIRST = new Set([...KEYBOARD, ...CLICKS]);

async function confirm(ctx: BetaComputerConfirmContext): Promise<boolean> {
  if (!ASK_FIRST.has(ctx.member)) {
    return true;
  }
  return askUser(`Allow the "${ctx.member}" tool?`);
}
```